Location does not decide the classification for sessions in the new projects experience: the Compliance API counts them as remote no matter where they run. A Claude Enterprise team after those transcripts should skip the local session endpoints, which cover sessions on users' machines. The right family is the remote session endpoints, which also return Claude Tag sessions that were started in Slack.